# Walkthrough: getting a report to Anthropic when the first routes fail

At the end of a very long Claude Code session, a developer answers the session quality survey and agrees to share the transcript. The session has Anthropic credentials and uses neither a third-party provider nor the Claude apps gateway, so Claude Code attempts an upload to Anthropic. On a third-party provider, on a gateway session, or without Anthropic credentials, it would have saved a local archive.

**First attempt.** Claude Code prints `Couldn't share the transcript.` Uploads must fit within 8 MiB, and Claude Code trims a long session's share step by step to get there. The message therefore means that no trimmed version could go out, or that a network or server error blocked the upload. On the local-archive path, the same words would mean that the archive couldn't be written.

**Second attempt.** The developer's other requests are working, so a network check isn't called for. They run `/feedback` to send the transcript along with an account of what happened. This time the result begins:

```text
Couldn't send feedback (server returned 403: Access Forbidden)
```

The `403` is the feedback service's response code. `Access Forbidden` is the service's own message, which is shown only when the service supplies one.

**Third attempt.** The failure repeats, so the developer files the report at github.com/anthropics/claude-code/issues. That fallback applies when sends keep failing with a server status, a timeout, an unreachable service, or no reason at all. Anyone can read those issues, so the developer describes the behavior in prose and includes no code, no transcript, and nothing else confidential.